**Worked example: triaging a wearable speech model**

Suppose an in-house lawyer uses the `fto-triage` skill from the `ip-legal` plugin in Anthropic's claude-for-legal repository. The skill gives a freedom-to-operate (FTO) first look, not an FTO opinion. The lawyer types the example that the skill itself provides:

```
/ip-legal:fto-triage "an on-device speech recognition model for consumer wearables, US launch first"
```

The quoted description is optional. With only a subject, or nothing after the command, the skill would ask for the details.

*Intake and search.* The skill directs Claude to gather the product or process, technical detail, jurisdictions, known patents and timing. If Solve Intelligence Patents or another patent-research MCP connector is available, a preliminary search comes next. If none is, the output has to state that, and the work continues on whatever patents the lawyer supplied.

*Claim chart.* For the 2–5 most plausible patents, the skill calls for a first-pass chart against each independent claim, element by element. The literal read comes first. Doctrine-of-equivalents issues are flagged separately, and indirect or divided infringement is flagged too.

*Open questions.* Next comes a list of what a real FTO study would resolve: enforceability, prosecution history, IPR outcomes, license availability and the assignee's enforcement history.

*Memo.* The triage memo is written to the matter folder or the practice outputs folder, under the work-product header that fits the user's role. It closes with recommended next steps and a willfulness note, which says that knowledge of specific patents factors into willfulness if the company proceeds without further counsel review. Had the user been a non-lawyer, the memo would also end with the skill's non-lawyer gate.